Responsibility for a legal position in work product prepared with Anthropic's legal plugins rests with the attorney who used them; neither Anthropic nor the plugin carries it. Alongside that allocation comes a caution that many of the covered areas involve law that is still evolving and not settled. Both points are made in the README of Claude for Legal, found in the repository anthropics/claude-for-legal.